**Weird log: the last `tool_use` block in a stream has half an input and no closing event, and nothing comes after it. Did my parser drop something?**

Your parser may be fine. That pattern is how the Claude API streams a strict tool call (one for a tool with `strict: true`) that ended unfinished after you had received part of it. The block stays open, and it has three marks: `content_block_stop` never arrives for it, its input is cut short, and no other block follows.

Look at how the stream ended. You'll find `stop_reason: "schema_enforcement_failed"`, an early stop such as `max_tokens`, or an `error` event. None of those endings makes it safe to run the response's tool calls, including the ones whose blocks did close. Leave the open block out of your next request too.